**Surely I have to address my reply to the subagent's thread myself? I've been keeping a lookup table of tool calls to thread IDs for routing in Claude Managed Agents.**

Routing doesn't need that table, because the server sends your response to the correct session thread automatically. What it needs is the ID of the call. For a permission request, post `user.tool_confirmation` with `tool_use_id`. For a custom tool's output, post `user.custom_tool_result` with `custom_tool_use_id`. In the Python SDK, where `event_id` is the pending call's event ID, an approval carries no thread ID:

```python
client.beta.sessions.events.send(
    session.id,
    events=[
        {
            "type": "user.tool_confirmation",
            "tool_use_id": event_id,
            "result": "allow",
        }
    ],
)
```

A confirmation sent before the call's own event has arrived on the primary stream (the session-level event stream) can return a 400 error. Managed Agents is in beta, with the header `managed-agents-2026-04-01`.